**A planning conversation: two engineers sort the causes of broken thinking**

Mara owns a support bot that runs on Claude Haiku 5.5 through the Claude API. Dev is helping her migrate it for preserved thinking, the check that ties each `thinking` block to the `system` prompt, `tools` and messages sent before it.

**Dev:** I found three edits in the request builder. The system prompt carries a timestamp, a reminder is injected each turn and later stripped, and the tool set grows when a plugin connects.

**Mara:** One very long conversation lost nearly all its reasoning. Is that conversation the top tier?

**Dev:** Conversations don't have tiers. Causes do. The timestamp is tier 1, accidental, wherever it appears. The reminder and the tool change are both tier 2, fixable. We order by tier, and reasoning lost only decides between causes that share one, so here it settles reminder versus tool change.

**Mara:** Can you tell which edits we meant to make?

**Dev:** The code shows me what changes, and it can't show me intent. You are the only one who can say which edits are deliberate.

**Mara:** The reminder is intentional. The timestamp was an oversight. What else do you need?

**Dev:** A capture of real request bodies, a test slice, and live replays against the API. The workflow is interactive on purpose: each of those needs your involvement or approval, and that includes every live replay, not only the first.

**Mara:** I'll pull the capture today. Ask me before each replay.

Dev records the three causes with their tiers and leaves the reasoning-lost figures empty until the measurements exist.